The Email field on the Account tab of Claude for Government holds the address you sign in with. Both that address and your name come from your agency's directory, and the tab only displays them in read-only form. If either is wrong, send the correction to the team that runs your agency's identity provider or directory.